`/review-commerce-agent`, a command in the commerce-builder Claude Code plugin, handles skills and code modules differently when it converts an existing shopping or merchant agent onto the anthropics/commerce-agents reference. Skills are the form in which the reference holds an agent's procedures. A code module is imported on Python or ported in another language, but for skills the command's instruction is a single line: "Skills are copied unchanged."